**AWS GovCloud (US): conditions for using Claude Opus 5.6**

AWS GovCloud (US) customers can get Claude Opus 5.6 on Amazon Bedrock in one form only, with zero data retention. Access is limited to customers who are eligible for Enterprise Frontier Safeguards. Eligibility is the condition, and you don't set up Enterprise Frontier Safeguards to obtain this access. To learn whether a particular account can use the model in GovCloud (US), ask your AWS account team.